**Q: Before I schedule a Claude survey, is there any way to guess how many answers I'll get?**

Yes, check the estimated reach panel, which you review together with the preview just before scheduling. It gives three figures: the number of users in the audience you selected, how many of them are active in Cowork or chat, and the number of responses to expect. If you aren't ready to commit after seeing those figures, you can save the survey as a draft instead of scheduling it. Surveys are created under Analytics > Surveys and are in beta for Claude Enterprise plans; organizations with customer-managed encryption keys (CMEK) can't use them during the beta.